**If our bucket is down over a long weekend, does Anthropic just hold the EFS records until we're back?**

*I assumed they queue up indefinitely.*

They don't. With Enterprise Frontier Safeguards (EFS, beta) on Claude Models on Google Cloud (Google managed), retained prompts and responses are stored in a Cloud Storage bucket in your own project. Any record that can't be written there within 72 hours is lost, so an outage that runs past three days costs you data.

Two actions are expected as soon as the bucket becomes unavailable: restore access, and tell your Anthropic account team right away. A shorter clock runs too. After a grace period of up to 24 hours, the affected end customers' requests to the models that EFS covers are refused.